`ANTHROPIC_BASE_URL` supplies the server address to two of the three clients that can call a self-hosted Claude Managed Agents server: the official SDK and the `ant` CLI. Both read it from the environment. The third client, cURL, sends a raw HTTP request to whatever URL you type, so that URL has to be edited. Wherever an example names `https://api.anthropic.com`, substitute `$ANTHROPIC_BASE_URL` so that the request goes to your server.